**Q: Our Claude API workflow is slow. Apart from getting faster token generation, what can I actually change? We already hide thinking, so I figure that's handled.**

Faster output is only one of five ways to shorten a task:

1. Make fewer calls.
2. Shorten time to first token, the wait before each response starts.
3. Produce fewer output tokens.
4. Get faster output, in tokens per second.
5. Spend less time outside the model, for example in tools, queues or your own processing.

Hiding thinking doesn't handle the third item. Thinking tokens count as output tokens whether or not they're displayed, so undisplayed thinking still adds to the task's time. Work out which of the five accounts for most of your wait, try a change there, and measure it.